**`stream.finalMessage()` and the event loop under a single `try`**

`await stream.finalMessage()` is one of two places where the TypeScript Claude SDK can reject on unparseable input from an `eager_input_streaming` tool. The SDK builds the input at the `content_block_stop` event, and the error hits whatever is being awaited then: the event loop if there is one, otherwise the final read.

```ts
try {
  for await (const event of stream) { /* handle events */ }
  const message = await stream.finalMessage();
} catch (err) {
  // handle only the parse error; rethrow typed API errors
}
```